After your customer-managed encryption key becomes usable again, expect a gap in the events your receiver saw. Anything Anthropic failed to deliver during the outage to a Claude API organization webhook endpoint (beta) that depends on the key has been discarded, with no later resend. The outage leaves endpoints enabled, so deliveries pick up when key access returns. Filling the gap is your job: catch up on missed events, for example by listing your keys and validating each one.